During cooking-class demos, an instructor runs a small Python script on a projector and asks Claude for ingredient substitutions. The audience stares at an empty terminal until the full answer lands.

Messages API streaming in the Anthropic Python SDK fixes this with a few lines. Open `client.messages.stream()` in a `with` block, then loop over `stream.text_stream`, which yields the text as it arrives:

```python
import anthropic

client = anthropic.Anthropic()

with client.messages.stream(
    max_tokens=1024,
    messages=[{"role": "user", "content": "What can replace buttermilk in pancakes?"}],
    model="claude-opus-5-6",
) as stream:
    for text in stream.text_stream:
        print(text, end="", flush=True)
```

The request takes `model`, `max_tokens` and `messages`. In the `print` call, `end=""` keeps the fragments joined without added line breaks, and `flush=True` pushes each one to the screen immediately.